For an assistant in Claude Code to answer an iMessage conversation, it needs to say which chat to send to and what to say, and it may want to attach files. Anthropic's iMessage plugin covers this with `chat_id`, `text` and the optional `files`, where each file is given as an absolute path and goes out as its own message. Text is auto-chunked. These parameters belong to the plugin's `reply` tool.